`defaultTextMapSetter` is the last of three arguments in the OpenTelemetry call that links Claude API spans to an application's trace when the Anthropic SDK is not used. TypeScript code that reaches the Claude API over raw HTTP or through a different client calls `inject` on a `W3CTraceContextPropagator`. The call receives the active context, the outgoing request headers and the setter, and it writes the active span's trace context into those headers. It needs two packages, `@opentelemetry/core` and `@opentelemetry/api`.

```typescript
// headers: the headers of the outgoing Claude API request
new W3CTraceContextPropagator().inject(context.active(), headers, defaultTextMapSetter);
```